**A `tar` error while preparing a new Compose release**

`tar` is one of the commands that prepare a new release of self-hosted Claude Managed Agents on Docker Compose. If it fails, fix the cause and rerun all the preparation commands. Those commands overwrite the new `.env` and `compose.config.yaml` each time, so save any edits to the two files first and then retry in the same terminal.